Claude for Excel and Claude for PowerPoint are Anthropic's add-ins that bring Claude into Microsoft's spreadsheet and presentation applications. In the article "Advancing Claude for Excel and PowerPoint," Anthropic announced that the two add-ins had begun sharing the full context of a user's conversation across all open files. As a result, Anthropic said, every action Claude takes in one application is informed by everything happening in the other.